A 401 from the Anthropic Admin API during an interactive admin session calls for exporting the token again, since `org:admin` OAuth tokens obtained through an `ant` CLI login don't last long. The line to repeat is the one used right after logging in under the `admin` profile: it reads the access token from `ant auth print-credentials` and stores it in the `ANTHROPIC_AUTH_TOKEN` environment variable.

```bash
export ANTHROPIC_AUTH_TOKEN=$(ant auth print-credentials --profile admin --access-token)
```